**Why Asana keeps agent work on shared tasks**

Asana, whose agents are called AI teammates, prefers that people work with them in the open rather than in private chats. Arnab Bose, Asana's Chief Product Officer, explained the reasoning in Anthropic's September 29, 2026 article "Agents you can coach: how Asana builds human-agent teams with Claude."

Bose granted that someone highly fluent with AI could probably get great responses from a one-on-one agent and then post the resulting document into Slack or Asana. The difficulty comes at review time. The other people reading that document don't know what the prompt was or what back-and-forth followed, so if they disagree with the guidance the author gave, they have no way to get aligned on it. A shared task avoids this because the request, the pushback and the output are kept in one place, and reviewers can revise the instructions as well as the result.

From this, the article draws three practices. Teams should bring agents in where work is reviewed. They should make it visible that an AI agent, not a human colleague, is doing the work. They should also let reviewers coach the agent, which Asana's agents support by posting their plan and steps in the shared task.

Bose applied the same logic to the daily digest produced by At-Risk Renewal, an AI teammate that reports on at-risk customer renewals. Leaders could probably have Claude generate such a report for themselves, he said, but the aim is a standardized report in a shared workspace that gets better with every run.

His broader view is that "today every team is part human, part agent." Asana designs for one shared context for both, a distinct identity for each agent so that its contributions and access can be audited, and a durable record of what agents can learn.